**Job marked "done" although the agent declined**

*Our Python worker closes tickets when a Managed Agents session idles. One ticket closed with no real work behind it. The check is below. What's wrong?*

```python
refused = event["stop_reason"]["type"] == "refusal"
```

That line looks at one field only. On the Managed Agents `session.status_idle` event, a refused turn can report `stop_reason.type` as `"end_turn"`, so this test can take a refusal for a completed turn. Add `stop_details`, and guard for `null`, which that field can hold:

```python
details = event.get("stop_details") or {}
refused = (
    event["stop_reason"]["type"] == "refusal"
    or details.get("type") == "refusal"
)
```

Either match means that the turn was refused. Managed Agents streaming refusals are always on and have beta status on the Claude API and Claude Platform on AWS.